**An authorization server whose name doesn't match its address**

Simone is testing an MCP server against a half-configured development authorization server. Its metadata names an `issuer` that differs from the URL, and the MCP Inspector won't accept it. The team that owns the server can't correct it until next week.

The field `oauth.skipIssuerMetadataValidation` in the server's Inspector catalog entry addresses this case. Set to `true`, it makes the Inspector accept authorization-server metadata whose `issuer` does not match its URL. The default is `false`.

Turning it on weakens a security check. The setting belongs to one server's entry, so Simone enables it there alone and plans to remove it once the metadata is fixed. Only `true` is ever written to the catalog file, which means any entry showing the field after the Inspector saves it has the check relaxed.